Priya tracks software versions for a design agency's IT desk. In late December 2026, her inventory showed three different Claude Desktop builds, and two of them seemed to have no release notes of their own.

Each build carried its own bundled Claude Code version. Claude Desktop v19.56994.1, released on 2026-12-22, bundled Claude Code 2.1.355. Some computers received v19.56994.0 first, with Claude Code 2.1.354, and the notes of v19.56994.1 cover that build as well. Claude Desktop v20.3155.0, released on 2026-12-24, bundled Claude Code 2.1.358, and its notes were listed under v20.3155.1.

For her inventory, Priya reads the v19.56994.1 notes for both 19.56994 builds and the v20.3155.1 notes for the 20.3155.0 machines. She records 2.1.354, 2.1.355 and 2.1.358 as the Claude Code versions of v19.56994.0, v19.56994.1 and v20.3155.0.